**Groups 4 to 6 of the Claude for Manufacturing Interview, in Sequence**

The `onboarding` skill in Anthropic's Claude for Manufacturing plugin runs a ten-group interview with a plant person such as a supervisor or quality manager. The middle groups proceed as follows.

**Group 4, time configuration.** Following `time-config.md`, the interview settles time zones per data source, the shift pattern, where the production day's boundary falls, attribution across midnight, and how planned production time is defined. The group ends with an offset self-check.

**Group 5, first part: vocabulary.** The suggested questions are "Do you call it a job, a work order, or a traveler? And is it a cell, a line, or a work center?" Claude is told to capture the plant's word for its organizational units and for each of the six join keys, whose canonical names belong to the `data-consolidate` skill. Outputs display the plant's words. When one of them collides with a build term, both get recorded. "Work order" collides every time, because maintenance systems give repair tickets the same name.

**Group 5, second part: report depth.** One optional question asks whether an NCR (nonconformance report) or an 8D (a structured problem-solving report) should open with a summary or give full detail straight away. The answer is stored as `summary-first` or `full`, and deferring it means `full`.

**Group 6, sites.** The question is whether there is one plant or several. With several, Claude gathers the names, asks which site is the default when a run does not say, and then takes groups 4, 5 and 7 site by site. Inheritance keeps this short, as in the sample prompt: "Brantford — same vocabulary and capability as Fairview, or different? I only need the differences."